**Q: This might be a silly question, but Claude sits in our Slack incident channel with the On-Call Kit. What are we supposed to do when Slack is the thing that's broken?**

You use a plan your team wrote beforehand. The `ONCALL.md` policy template in Anthropic's On-Call Kit has a line for the out-of-band path, a human-owned note saying where the team coordinates when Slack is unavailable. The example it gives is the pager's own incident notes plus a video-call bridge.

The template says plainly that "Claude can't help here". The line is in the policy so that the team settles the question before an outage and isn't deciding in the middle of one.